The eval health checklist, a set of soundness checks for an evaluation of a Claude API application, is run again at two milestones. The first comes before the first full paid pass of the eval. The second comes before round 1 of a hillclimb, the iterative effort to improve a system against the eval. Both reruns apply whether the eval was freshly written or brought in as an existing one.